**My cost report has a `wrkspc_` ID that doesn't appear when I list our workspaces. Where did it come from?**

It may be your default workspace. In a Claude Console organization, the beta Usage and Cost Analytics API reports the default workspace under its own `wrkspc_` ID, while the List Workspaces endpoint omits that workspace unless the request includes `include_default=true`.

To confirm, send the unfamiliar `workspace_id` to the Get Workspace endpoint. If it is the default workspace, the response contains `"name": "Default"`. When you build a table that maps IDs to names for your reports, call List Workspaces with `include_default=true` so that the default workspace is in it.